# Worked example: two cache problems, one report

A document-analysis service on the Claude API uses prompt caching, yet its follow-up turns read nothing from the cache. The developer enables cache diagnostics by sending the prior response's `id` as `diagnostics.previous_message_id`. A follow-up response includes these fields:

```json
{
  "usage": {
    "input_tokens": 42,
    "cache_read_input_tokens": 0,
    "cache_creation_input_tokens": 41850,
    "output_tokens": 210
  },
  "diagnostics": {
    "cache_miss_reason": {
      "type": "system_changed",
      "cache_missed_input_tokens": 41850
    }
  }
}
```

**Reading the type.** `system_changed` says that the `system` parameter is not what the previous request sent. The developer finds the current time interpolated into the system prompt, a typical culprit along with request IDs and other per-request values.

**Reading the number.** `cache_missed_input_tokens` comes with all four `*_changed` types and estimates the input tokens that follow the divergence, here 41850. Because it derives from byte lengths prior to tokenization, the developer uses it to judge magnitude and keeps it out of cost reports. It need not equal `usage.input_tokens` and can occasionally exceed it.

**First repair.** The system prompt becomes a byte-stable constant, and the time goes into the `user` message that is about to be sent.

**Second report.** The next comparison returns `messages_changed`. This problem existed all along, but diagnostics names only the earliest divergence, and the system prompt change had masked it. The new type means that model, system and tools now match, while an older entry in `messages` was altered, reordered or removed. The service had been shortening old assistant turns before resending them.

**Second repair.** History becomes append-only, with assistant `content` and any `tool_result` blocks echoed back verbatim.